**Q: "Claude Models on Google Cloud (Anthropic managed)" is just the new name for Claude on Vertex AI, right? I'll follow that setup for my Vertex project.**

No, these are two different offerings. Vertex AI's new name is Google Cloud's Agent Platform, and Claude offered there is managed by Google. Claude Models on Google Cloud (Anthropic managed) is the Claude API run by Anthropic, which you reach through your Google Cloud project.

The Claude Code setup differs between them. If your organization uses Claude through Agent Platform, follow the Claude Code setup for Google Cloud's Agent Platform, not the Anthropic-managed one. Work out which of the two offerings you use before configuring anything.